Marisol runs a small game studio and spends hours a day in Claude Code. She has noticed that a little word cycles next to the animation while Claude works, things like "Accomplishing", "Architecting", or "Baking", and she wants her team's sessions to show words of their own.

That word comes from the spinner, the indicator Claude Code shows while a turn is in progress, and the `spinnerVerbs` setting customizes its rotation of verbs. The key works in any settings file. For herself alone, Marisol can use `~/.claude/settings.json` (user settings). For one project she can use `.claude/settings.json` (project settings) or `.claude/settings.local.json` (local settings). An organization can also deploy it in managed settings.

```json
{
  "spinnerVerbs": {
    "mode": "append",
    "verbs": ["Pondering", "Crafting"]
  }
}
```

With `spinnerVerbs` unset, which is the default, Claude Code uses its built-in verbs.